**Q: My IAM trust policies look right, so Anthropic should be able to assume the roles. Yet Test setup for Enterprise Frontier Safeguards storage fails at the IAM roles. What else could block it?**

A correct trust policy isn't always enough. Find out whether your AWS organization has a resource control policy (RCP) that denies AWS STS actions to principals outside the organization. Under such an RCP, AWS rejects Anthropic's requests to assume the roles no matter what the trust policies say, and **Test setup** in the Claude Console fails at the IAM roles.

The fix is an exception in that RCP for Anthropic's AWS account, `804820989669`. Customer-owned storage on Amazon S3, part of Enterprise Frontier Safeguards (EFS, beta), needs this exception only when such an RCP exists. Organizations without one skip the change.